An app built on the Zoom Video SDK for Web learns about arrivals, departures and state changes through events, and the Zoom plugin's web reference makes five listeners mandatory. A join fires `user-added` and a departure fires `user-removed`. A change in mute or video state arrives as `user-updated`. Another participant switching video on or off triggers `peer-video-state-change`. Connection status, with `payload.state` values such as 'Connected', 'Closed' or 'Reconnecting', comes through `connection-change`. Each listener is attached with `client.on()`:

```javascript
client.on('user-added', (payload) => {
  console.log('User joined:', payload);
});
```